**Our GKE cluster is still on 1.35. We want a newer self-hosted Claude Managed Agents release, and we also have to get the sandboxes onto Agent Sandbox `v1beta1`. Which comes first?**

The release upgrade comes first. On any GKE version before 1.36.3-gke.1767000, which includes your 1.35 cluster, complete the self-hosted Claude Managed Agents upgrade. Start the move from the `v1alpha1` API to `v1beta1` only when you're sure that you'll stay on the new release.

The move is hard to back out of: it begins by upgrading the cluster to 1.36.3-gke.1767000 or a later 1.36 version, and GKE can't go back to 1.35. Rolling back to self-hosted release 0.16.0 or earlier needs 1.35.